**What `requires_action` means on a turn span**

*Turn span shows stop reason `requires_action`. Claude Managed Agents, OpenTelemetry. Did something fail?*

That stop reason marks a handoff to your application. When the model asks to use one of your custom tools, the turn ends with `requires_action`. The Anthropic SDK's session tool runner then executes the tool, which the trace shows as an `anthropic.custom_tool_use <tool name>` span. For a tool called `list_issues`, the span is `anthropic.custom_tool_use list_issues`. The runner returns the result by calling `sessions.events.send`, and that request starts a new `anthropic.session.turn` span. Look for the rest of the agent's work in this second turn. The custom tool span comes from the SDK, so it appears only with SDK tracing set up.